**Estimating the savings before flattening an agent for Claude API batch processing**

Suppose a scheduled agent audits product listings. For each listing it calls tools to fetch the description and the style guide, then gives a verdict. A sound estimate of the batch version takes three steps.

**Step 1: confirm that the loop can disappear.** Batch requests are single-shot, so no tool round trip can happen while a batch is running. The audit qualifies only if code can fetch the description and guide beforehand and place them in one request. This flattening works for some loops and not others, and it is a change of architecture rather than a setting. The model reasons differently once its inputs arrive all at once.

**Step 2: price the tokens as a range.** The batch discount is 50% on every token in the request, and that includes cache writes and cache reads, so caching the shared style guide and batching combine. Cache hits inside a concurrent batch are best-effort, however. Compute a low figure in which most requests read the guide from the cache and a high figure in which few do.

**Step 3: put quality beside the price.** Anthropic's cookbook offers a reference point. Its worked example pre-fetched a tool loop's inputs into one batch request and ran at roughly half the cost of the interactive configuration, while holding its pass rate less firmly. That result is directional and comes from a different workload, so run both versions of the audit against the same evaluation set and compare cost per correctly completed listing.